Last month a senior accountant typed in corrected values for a few token receipts by hand. Now a junior colleague is repricing the same date range, which also contains one-way transfers, and the senior wants to know how those two groups will be treated.

In the TRES Finance plugin for Claude Code, `tres-asc845-swap-reprice-skill` has a rule for each. Transactions that have only outflows (assets surrendered) or only inflows (assets received) are skipped, because they are not complete swaps. The one-way transfers are therefore left out of the repricing.

A subtransaction, meaning one leg of a transaction, that already has `isManualFiatValue == true` is flagged for user review, because it was already manually repriced. The preview also shows a count of already-manually-priced subtransactions being overwritten, and no mutations run without explicit user confirmation.